Teams that use Argo CD, Kustomize or `kubectl apply` don't get separate setup paths when they newly install the tunnel stack for a Claude Enterprise MCP tunnel. All three tools fall under the Helm path, with the condition that Kustomize and `kubectl apply` require your own server certificate for the stack's proxy. Deploying on a Linux host is what the other path is for, and that one is Docker Compose.